Floot's database and resource tools include `execute_sql`, `query_database`, `pull_database_schema` and `provision_resource`. The first three concern the database, and the fourth concerns resources. Floot is a Claude marketplace plugin for building and hosting websites and mobile apps, and its listing says that every Floot project comes with a database.